Students at a music school keep entering their online lessons before the browser has asked about the camera or microphone. The school's developer, Jonas, wants that question settled before anyone joins the embedded Zoom meeting.

The "Web SDK Embedding" guide in the Zoom plugin, a partner-built Claude plugin in Anthropic's knowledge-work-plugins repository, requests media permissions before joining with this function:

```javascript
async function requestMediaPermissions() {
  try {
    await navigator.mediaDevices.getUserMedia({ 
      video: true, 
      audio: true 
    });
    return true;
  } catch (err) {
    console.error('Permission denied:', err);
    return false;
  }
}
```

One `getUserMedia` call asks for both video and audio. The try/catch turns the outcome into a simple answer: `true` when the request succeeds, and `false`, with an error logged to the console, when permission is denied. Jonas can run it first and use the result to decide what happens next.